`client.messages().withRawResponse().create(params)` creates a message through the Claude API and returns a raw response of type `HttpResponseFor<Message>` in the Anthropic Java SDK. That object has a `requestId()` method, which reads the `request-id` response header and returns it as an `Optional<String>`. The value identifies the request, and it belongs in any report about that request sent to Anthropic.

```java
import com.anthropic.core.http.HttpResponseFor;
import com.anthropic.models.messages.Message;
import java.util.Optional;

HttpResponseFor<Message> message = client.messages().withRawResponse().create(params);

Optional<String> requestId = message.requestId();
```